**Is there anything for Claude that shows wholesale hotel prices, or am I stuck with the regular public rates?**

Yes, there is a plugin for this called Brek - Hotel Wholesale Booking. It is listed in the Claude marketplace on claude.com, where an "Add to Claude" link lets you add it. The listing sums up its purpose in one line: "Search and compare hotels with public and private wholesale rates." That means the Brek plugin covers both kinds of rate when you look for a hotel. One condition applies to the private side: according to the listing, exact private prices are handled on brek.com, along with sign-in, payment and booking.